# Service Accounts in the Claude API: Identity and Authorization

A service account in the Claude API is a named, non-human identity that belongs to an organization. It stands for a workload rather than a person, and it exists so that workload identity federation rules have something to target. A deployment bot in a CI system is a typical case, and such an account might carry the name `ci-deploy-bot`.

The object itself is small. A service account is a pure identity: a name plus the organization that holds it. Authorization lives on whatever references the account, and the things that reference it are the federation rules. Someone who is studying how a workload is authorized therefore reads the federation rules that point at its service account.

New service accounts come from the Create Service Account endpoint, one of the Claude API's beta organization (admin) endpoints. The call is `POST /v1/organizations/service_accounts`, or in full `https://api.anthropic.com/v1/organizations/service_accounts`, and the account that it creates lands in the caller's own organization.

At creation, the account receives an org-level role through the optional body parameter `organization_role`. Two values are valid, `"admin"` and `"developer"`. A request that leaves the parameter out produces a `developer` account.

That role matters when tokens enter the picture. An OAuth scope such as `org:admin` does not override it: a token with the `org:admin` scope can do only what the service account's roles allow. The scope name alone is therefore not enough to predict what a workload's token can do, and the roles of the service account have to be read alongside it.